**Write-up template: reporting a timed comparison between two Claude app configurations**

Fill in this form after a latency round of an eval hill-climb, the loop that changes a Claude-powered app and re-measures it on a fixed eval. Each field carries a note on what a trustworthy entry looks like.

**Wait measured:** ______
State whether it is time to finish or a first-token metric. This decides what each result row's `latency_s` contains: the entire task's seconds in the first case, the first call's value in the second.

**Run order:** ______
The configurations should have been interleaved.

**Client and path:** ______
Name the measuring client and the path it used. Both stay the same for every configuration.

**Concurrency:** ______
Enter the fixed value used for timed runs. A maxed-out setting is not acceptable here.

**Retry waits and failed attempts:** ______
The runner scaffold leaves both out of `latency_s`. If retries might contribute to the slowest tasks, attach the separate record of them.

**Percentile and values:** ______
Give the chosen percentile for each configuration, calculated from the rows in `results.jsonl`. Do not copy the report's latency column, which is a mean.

**Verdict:** faster / slower / can't tell
A difference counts only when it clears the noise rules reflected in the fields above. When it cannot be told apart from noise, "can't tell" is the result to report.